Application code stays untouched, as far as the base URL goes, when a VPC reaches Claude Platform on AWS over AWS PrivateLink. This holds for the SDK client and for cURL alike. The condition is that the interface endpoint has private DNS enabled, which makes lookups inside the VPC resolve the service's private DNS name to that endpoint. That name is the usual base URL hostname, `aws-external-anthropic.{region}.api.aws`.